**Using the error code to split 429 handling**

The error code on a Claude API 429 lets your program tell the usage tier's monthly spend cap apart from a rate limit. The check is needed because both arrive as `rate_limit_error`. A 429 caused by the tier spend cap comes without a `retry-after` header, the header that normally states how long to wait, and requests keep failing until access resumes.